Two Claude models power an email client: Claude Haiku 5.5 sorts messages and Claude Sonnet 5.6 drafts replies. After working out by trial how fast the sorting traffic could grow without 429 errors, the developer reused that pace for drafting and kept it in a config file.

Those numbers don't transfer reliably. A Claude API ramp limit caps the growth of an organization's token usage on a model, and two values shape it: the step, which is how far above the recent per-minute peak usage can go each minute, and the starting amount, which is the floor. Both vary by model, and both can change.

A better guide is the ramp limit error itself. Its message usually states the current ramp limit, the step, and the organization's rate limit. The client should log the full message for each model, and cope when those figures are absent.